**One of my responses came back with a container. I assumed re-sending the message history is all the state I need to carry forward in my Go tool loop. Correct?**

History alone is not enough from that point on. In a manual tool loop on the Claude Messages API, once a response has a container, you must send that container's ID on every later request. Keep the ID in a variable outside the `for` loop so that each subsequent `client.Messages.New` call in the Anthropic Go SDK can include it.

The rule covers resumes too. When a response stops with `pause_turn` (`anthropic.StopReasonPauseTurn`, meaning a server-side tool hit its iteration limit) and you re-send to continue, that request carries the container ID just as a request with tool results does.